Only an outright rejection triggers the watchdog in a comic-script drafting platform. Its author suspects that quieter states also mean a studio's no-retention service should end, and plans to strip the studio's eligibility flag whenever anything looks off.

Half of that plan is right. For a marked zero data retention (ZDR) customer on Claude Platform, two more `programs.efs.status` results require stopping ZDR:

- `pending` after it was `active`, so the watchdog must remember the earlier value.
- `active` while the `data_retention_exemption` feature stays `inactive` for more than a few minutes, so it needs a timer.

Stripping the flag is wrong in the `active` case. The mark must stay, because removing it ends the customer's Enterprise Frontier Safeguards (EFS) approval. Stopping ZDR means moving the studio's requests for models under the platform's ZDR terms to 30-day retention.